A support team lead at an online furniture shop knows that incoming messages need sorting but has never written instructions for a language model and does not know where to begin. The Anthropic Console has a built-in prompt generator for this situation. The lead describes the task in plain words, and Claude writes a high-quality prompt for it. Anthropic's own example of such a description is "Triage inbound customer support requests". In its July 9, 2024 announcement, Anthropic said the generator was powered by Claude 3.5 Sonnet, and that writing a great prompt can be as simple as describing a task to Claude. The team lead types the description into the generator and receives a prompt to work from.